Nine of every 10 sales reps surveyed reported an edge in competitive deals, and no respondent placed the product's design quality below the bar their own designers set. Users also put the speed of creating sales assets at 4.5x compared to previous workflows. All of these figures are self-reported results from early customer surveys about Mutiny, whose agents on the Claude Platform generate branded pitch decks, deal rooms and business cases.